A developer adding a live status line to an event-planning agent is filling in the team's feature comparison sheet. One column records each feature's data retention status, and she wants the entry to be accurate.

The status line uses progress updates, the short notes that Claude writes between tool calls for whoever is watching the agent. They are displayed through a Messages API beta on select models, by setting `thinking.display` to `"updates"` and sending `thinking-display-updates-2026-08-18`.

Progress updates are eligible for zero data retention, and the endpoint this applies to is `/v1/messages` with `thinking`. The eligibility carries a condition: restrictions apply to the group of models that Anthropic calls Covered Models. An accurate entry therefore reads "eligible, with restrictions for Covered Models," and she should check whether the model her agent uses belongs to that group.